A student building a virtual classroom finds that her caption panel and language dropdown stay active even after the teacher changes the rules for the session. The Zoom Video SDK for Web fires three caption events that each pass a single boolean. `caption-enable` reports captions being enabled or disabled, `caption-language-lock` reports the host locking or unlocking the transcription language, and `caption-host-disable` reports that the host disabled captions. The guide in the Zoom plugin for Claude connects them to app-defined UI functions:

```javascript
client.on('caption-enable', (isEnabled) => {
  if (isEnabled) { showCaptionUI(); } else { hideCaptionUI(); }
});
client.on('caption-language-lock', (isLocked) => {
  if (isLocked) { disableLanguageSelector(); } else { enableLanguageSelector(); }
});
client.on('caption-host-disable', (isDisabled) => {
  if (isDisabled) { hideCaptionUI(); }
});
```

With these listeners her panel shows or hides, and her dropdown disables or enables, to match the session.